`/regulatory-legal:matter-workspace` is the skill that manages matter workspaces in regulatory-legal, the Regulatory Counsel Plugin in Anthropic's claude-for-legal repository. It has five options: new, list, switch, close and none. The skill carries a condition on who should use it, which is that it is for multi-client private practice only.